A Voyage AI key can reach the vector database class of the September 2024 Claude Cookbook guide on Contextual Retrieval in two ways. It can be passed as the `api_key` argument, or it can be left out and set in the environment as `VOYAGE_API_KEY`, which the Python class looks up as a fallback. The guide itself relies on the fallback:

```python
base_db = VectorDB("base_db")
```

Either way, `VectorDB` uses the key to create its embedding client with `voyageai.Client(api_key=api_key)`.